The predefined IAM roles of Claude Models on Google Cloud (Anthropic managed) form a nested set, and each is granted on the Google Cloud project. `roles/claude.viewer` (Claude Viewer) holds every `get` and `list` permission on workspace resources. `roles/claude.user` (Claude User) keeps all of those and gains every other permission on workspace resources. `roles/claude.admin` (Claude Admin) keeps everything in Claude User and gains the permissions that are checked on the Anthropic organization.